Sana sells access to a tide and harbor data service through a remote MCP server protected by a fixed token. Her customers range from hobby sailors who pay nothing for Claude to shipping companies with organization accounts, and she wants to know who can connect before she writes her FAQ.

The feature involved is request header authentication, identified as `static_headers`, in which Claude sends a fixed API key or token in a request header on every call. For custom connectors, which are servers that a customer adds to Claude by URL, it is available on Free, Pro, Max, Ultra, Team, and Enterprise plans. A sailor on Free and a shipping company on Enterprise are therefore both covered. In each case the person who adds the connector enters the token once. Her FAQ can list those six plans by name.